**Q: If I type `/ship` in Claude Code and walk away, will my change be merged when I get back?**

It won't, because merging is your job. After you type `/ship`, the change moves through four steps:

1. **Pull request**: `/ship` can commit your work, push your branch, and open the pull request as you.
2. **Review**: Claude reviews the change using `/code-review`.
3. **Watch**: from your Claude Code session, Claude keeps checking the pull request and pushes fixes for failing checks, merge conflicts, reviewers' comments, and its own review findings.
4. **Merge**: when the pull request is ready, you merge it yourself.

The first three steps happen through Claude Code, and the last one is left to you.